The last three core questions of the demand-intake skill, in Anthropic's claude-for-legal litigation-legal plugin, concern deadlines, prior outreach and distribution. Deadlines means the external driver (statute of limitations, ongoing harm window, business event) and the recipient's compliance deadline, taken from the earlier per-matter posture step. Prior outreach covers informal contact, any response, and why escalation is happening now. Distribution covers delivery method, which has no practice-level default, the signer, and copies to internal stakeholders, counsel and the insurance carrier if tendering pre-demand.